Two tiles on a textile mill's dashboard disagree wildly. "Claude spend for the dye plant" shows nothing, while "Claude spend with no plant assigned" equals the whole company's bill. Both tiles filter on the same label name.

That pairing suggests a tag key that the organization hasn't created. In the Usage and Cost Analytics API (beta, header `analytics-usage-cost-2026-08-24`), a project tag filter on such a key behaves in two opposite ways: a value on the key matches nothing, and an empty entry on the key matches all usage. The developer compares the key in the request with the tag's name on the tags page in claude.ai (https://claude.ai/admin-settings/tags) and corrects it. If a filter on a real key still returns no rows, the value's case is the next check, because values are case-sensitive.